**Our product ships in Polish and Vietnamese. Neither appears in Claude's multilingual score table, so I assumed the table is the supported-languages list. Is it?**

It isn't. The table is a set of Global-MMLU benchmark results for 15 languages: English, Spanish, Portuguese (Brazil), Italian, French, Indonesian, German, Arabic, Chinese (Simplified), Korean, Japanese, Hindi, Bengali, Swahili and Yoruba. Claude is capable in many languages beyond those, and it handles input and output in most world languages written with standard Unicode characters. A missing row means only that the table gives no score for that language. Because performance varies by language, test Claude directly on Polish and Vietnamese content from your own use case.